**Which Python call returns this removal confirmation?**

```json
{
  "type": "slack_channel_deleted",
  "slack_channel_id": "slch_011CZkZmRt4vNq8sHbYw2KdX",
  "id": "slch_011CZkZmRt4vNq8sHbYw2KdX"
}
```

A response of this shape, repeating the same `slch_` ID in two fields, confirms that a Slack channel was removed from Claude Tag and can't be restored. A Claude Enterprise organization gets it from the beta Claude Tag API by placing an Enterprise Admin API key in `ANTHROPIC_API_KEY` and running this Python SDK call:

```python
client = anthropic.Anthropic()

deleted = client.beta.organization.claude_tag.slack_channels.delete(
    "slch_011CZkZmRt4vNq8sHbYw2KdX"
)
```